Zoom Realtime Media Streams (RTMS) must be started for each meeting, webinar or session, and the Zoom plugin for Claude's RTMS quickstart lists the methods by product. Meetings and webinars can start it from the Zoom client, the REST API, the Zoom App SDK, or autostart in zoom.us settings, with the webhook events `meeting.rtms_started` and `webinar.rtms_started`. Video SDK sessions start it from the Video SDK client or the REST API, with the event `session.rtms_started`. Zoom Contact Center Voice has a product-specific RTMS flow and product-specific events.